Rows that your database reports as email matches are only candidates, and accepting one blindly could sign a user in to an account that belongs to somebody else. Treat the case-insensitive query as a first filter. For each row, convert the letters A through Z to lowercase in the stored address and in the address from the signed ID token, leave every other character alone, and accept only full equality. Avoid built-in case functions, which might change letters outside that range. This is how Sign in with Claude (beta) handles the `email` claim.